The example text for Section 7.1 of the NIH/FDA clinical trial protocol template in Anthropic's clinical-trial-protocol skill opens: "Discontinuation from <study intervention> does not mean discontinuation from the study, and remaining study procedures should be completed as indicated by the study protocol." It continues that when a clinically significant finding is identified after enrollment, including but not limited to changes from baseline, the investigator or qualified designee determines whether participant management needs to change. Any new clinically relevant finding is reported as an adverse event (AE).